Imagine logs for many completed agent tasks, all run on the Claude API with no budget applied. The token spend that 99 percent of those tasks stay within is the recommended first number to try, and experiments move up or down from there. Whatever figure is chosen goes on the opening request and stays fixed until the task ends, because a mid-task change invalidates the cache. This is how to size and apply a task budget, a beta feature that requires streaming and that only some current Claude models support.